Claude Startups, Anthropic's program for early-stage founders building on Claude, gives its members access to discounts and credits worth up to $45,000. These come from companies building with Claude. The program page presents them under the heading "Tools to run an AI-native company." The $45,000 figure is stated as a maximum.